# Case comparison: one photo library, two Claude resolution tiers

A travel site captions its photos and is weighing Claude Haiku 4.5 against Claude Opus 5.6. Image cost is the number of visual tokens (28×28-pixel patches) multiplied by the input-token price, so the library was sorted by how each model treats each size.

Every model has a long-edge limit and a visual-token limit. An image past either is ordinarily scaled down, proportions unchanged, to the largest size that fits, which caps its cost. Screenshots and zoom images returned to the computer use and browser use toolsets are rejected instead, but captioning involves neither. Claude Haiku 4.5 is standard tier (1,568 px, 1,568 tokens), like all models outside Claude 4.7 and later. Claude Opus 5.6 is high-resolution tier.

**Group A: same on both.** Thumbnails at 200x200 px take 64 tokens, squares at 1000x1000 px take 1,296, and 1092x1092 px takes 1,521. Nothing is resized, so only price separates the models. For 1,000 of the 1000x1000 px squares, Claude Haiku 4.5 ($1 USD per million input tokens) costs about $1.30 USD and Claude Opus 5.6 ($4 USD per million) about $5.18 USD.

**Group B: resized on standard only.** A 1920x1080 px banner becomes 1456x819 px and 1,560 tokens on standard, against 2,691 tokens untouched on high-resolution. A 2000x1500 px photo becomes 1269x952 px and 1,564 tokens, against 3,888.

**Group C: resized on both.** A 3840x2160 px landscape drops to 1456x819 px (1,560 tokens) on standard and to 2576x1449 px (4,784 tokens) on high-resolution. A thousand of these cost about $19.14 USD on Claude Opus 5.6.